A genealogy site transcribes old parish records overnight. Its home-made scheduler reads a value from each response to learn how long to pause before sending more work. On Claude in Microsoft Foundry that value is always missing, so the scheduler never pauses.

Foundry leaves Anthropic's standard rate limit headers out of its responses. All nine are absent:

- `anthropic-ratelimit-tokens-limit`
- `anthropic-ratelimit-tokens-remaining`
- `anthropic-ratelimit-tokens-reset`
- `anthropic-ratelimit-input-tokens-limit`
- `anthropic-ratelimit-input-tokens-remaining`
- `anthropic-ratelimit-input-tokens-reset`
- `anthropic-ratelimit-output-tokens-limit`
- `anthropic-ratelimit-output-tokens-remaining`
- `anthropic-ratelimit-output-tokens-reset`

Switching the scheduler from one of these headers to another will not help. On Foundry, rate limiting is managed through Azure's monitoring tools; Azure Monitor, for example, tracks API usage, latency, and error rates. The developer removes the header-reading code, watches the nightly load there, and has the scheduler retry with exponential backoff when a request returns `429 Too Many Requests`.